An operations engineer for a furniture configurator app is filling in deployment values so a Claude agent can reach the private pricing MCP server. The team hasn't settled on automated or manual credentials, and she wants to record whatever is needed regardless.

Both deploy paths for MCP tunnels on Claude Platform (research preview, access by request) need two values, and both appear on the tunnel detail page in the Claude Console. That page opens after you click **Create tunnel**.

The first is the tunnel ID, which looks like `tnl_...`. The second is the tunnel domain, assigned automatically in the form `abcd1234.tunnel.anthropic.com`. The domain goes in two places: it is the proxy's `tunnel_domain`, and it is used in the server certificate's SAN (subject alternative name). Further values depend on whether she deploys with or without programmatic access.